**Organizing a workflow's progress view and reading input**

A Claude Code dynamic workflow, the JavaScript script that runs subagents through `agent()`, `pipeline()`, and `parallel()`, can also shape what you see while it runs. To put the upcoming agents under a heading in the progress view, the body calls `phase()` with a title. To display a message above those phases, it calls `log()`. Input supplied at invocation is read from the `args` global. Should the body contain a syntax error, it surfaces at the moment you run the workflow.